Financial PDFs packed with tables can come back as Markdown comparison tables with four value columns: current quarter, prior-year quarter, $ Change and % Change. For Apple's Q2 FY2023, the extracted report added six-month year-to-date tables too, such as total net sales of $211,990 million for the six months ended April 1, 2023 versus $221,223 million a year earlier. Claude Haiku 5.5 sub-agents produced these tables in the sample run of "Using Haiku as a sub-agent", which the Claude Cookbook published on March 13, 2024.